**Q: My eval functions are defined and my test cases are saved in a JSON file. What kicks it off?**

Load the file and hand its contents to the main function. In the Python evaluation pipeline from the Claude Academy course "Claude with Amazon Bedrock", the test cases live in `dataset.json` and the main function is `run_eval`:

```python
with open("dataset.json", "r") as f:
    dataset = json.load(f)

results = run_eval(dataset)
```

`run_eval` takes the loaded dataset rather than a file path. It loops over each test case, has it sent to Claude and scored, and returns all the results in one list. Expect a wait on the first run: even with Claude Haiku, a full dataset can take 30 or more seconds.